An audiobook publisher wants its Claude agent to normalize chapter recordings with tools installed on the studio's own server. The developer wonders whether picking an older model such as `claude-opus-4-6` would avoid anything experimental.

Self-hosted sandboxes in Claude Managed Agents fit this job. They move the agent's tool execution from Anthropic-managed cloud sandboxes onto infrastructure that the publisher controls, while Anthropic keeps running the agent. The choice of model doesn't change the feature's status, because self-hosted sandboxes are in beta on every model, `claude-opus-4-6` and `claude-opus-5-6` alike.

Using them requires the `managed-agents-2026-04-01` beta header. A beta header gives access to experimental features and new model capabilities before they become part of the standard API. The developer includes that header whichever model is configured, and the model itself is set on the agent, not on the environment.